**Questions and answers on the architecture of a Claude support bot**

*Our bot on the Claude API keeps gaining duties. Is it time for a new architectural layer?*

Not necessarily. The architecture can evolve as complexity grows, but two smaller measures come first. One is prompt engineering: confirm that the existing prompts are as effective as they can be. The other is to add tools to the prompt, which can include prompt chains, and test whether the bot then does what is required.

*If those are not enough, what does routing look like?*

For a bot with incredibly varied tasks, a separate intent classifier can direct the customer's first query. The developer builds a decision tree in which queries pass through the classifier and then continue into specialized conversations. Every one of those conversations has its own system prompt and its own set of tools. The classification is an extra call to Claude, so latency can go up.

*Our prototype calls Python functions from a Streamlit app. Can that be the deployment?*

Streamlit, a Python framework, suits examples and test deployments of the chat interface. Running Claude as a real-time support chatbot calls for an API service.

*How do we turn the Python code into such a service?*

Write a simple API wrapper around it. Flask and FastAPI are two examples of frameworks that can expose the code as an HTTP service. In its basic form, the service could take in the user's input and send back the complete Assistant response. A user-friendly web interface then gives customers a way to talk to the agent.